A kickoff invite is going out for adding safeguards to a newspaper's archive-research assistant on Claude Platform on AWS, and the project lead doesn't know whom to put on it.

Setting up Enterprise Frontier Safeguards (EFS, in beta) and running it afterward takes three roles:

- **A cloud admin** runs a setup file that comes from the Claude Console. The file creates the Amazon S3 bucket and a key, and it gives Anthropic access.
- **An Organization Admin** works in the Claude Console to connect the bucket, turn on EFS for each workspace, and attach any key.
- **Reviewers** from the newspaper review Safety Cases.

The first two roles carry out the setup itself, one on the AWS side and one in the Claude Console. The reviewers' work comes afterward, so the lead should invite people who will stay available once the assistant is live.